**A busy session at the edge of a page**

While a Claude Enterprise user is still working on their machine, that session may land at a page boundary of the Compliance API local session list, or at the top of a `created_at` window. The last-activity time shown there can momentarily be earlier than the truth. Fetching that session directly, or its messages, gives the exact latest retained call, which is why revisiting an older window from time to time is more thorough than stretching the overlap between polls. The UTC field that acts as a lower bound in lists is `updated_at`.